"Re-run evals before promoting any new agent version to the deployment" is one instruction that a founder takes away in the finalized Next directions, the plan for later versions of the agent. At the same stage, each agent version has its eval results recorded. An agent meant to run on a schedule also gets a Claude Managed Agents deployment, tested with a manual `run`, whose `initial_events` may contain relative dates only. Anthropic's launch-your-agent skill names this last step "make it theirs".